# Decision guide: workspace API key or Workload Identity Federation for the Claude API

A team deploying an automated job against the Claude API can give it a workspace API key or use Workload Identity Federation (WIF), which authenticates with short-lived OpenID Connect (OIDC) tokens. Four questions separate what changes from what stays the same.

**Do you already operate an identity provider?** WIF builds on one: AWS IAM, Google Cloud, or any standards-compliant OIDC issuer. If yours qualifies, federation removes the work of minting a static secret, storing it in CI, and rotating it, and leaves no such secret to leak.

**Do you want to trace activity to a named identity?** A workspace API key is itself a credential. A service account (`svac_...`) is an identity that has credentials. It is a named, non-human principal at the organization level, without an email, a password, or a Console login, and both federated tokens and service account keys act as it. Since each workload authenticates under a service account's name, auditing which workload acted as which account becomes easier.

**Will the job lose access by switching?** With the default scope it will not. The federation rule, which maps an incoming token to a service account, grants the OAuth scope `workspace:developer` unless set otherwise, and that scope gives the same access as a workspace API key. Certain product flows lock the scope to their own value. Rules made through the MCP tunnels create-tunnel modal, for example, are scoped to `workspace:manage_tunnels`.

**Does federation alter rate limits or usage attribution?** A federated token behaves like an API key here: its workspace's rate limits apply, and usage is attributed to that workspace. One prerequisite deserves a check before migrating. The service account must be a member of the token's workspace, or the token exchange fails.